Priya, a technical writer, has corrected some instructions in the anthropics/claude-quickstarts repository on GitHub, a collection of starter projects for building applications with the Claude API. She wants to draft her write-up offline and wonders what she will be asked to cover when she proposes the change.

The repository's pull request template, stored at `.github/pull_request_template.md`, gives her the outline. It has six sections in this order:

```markdown
## Description
## Quickstart
## Type of Change
## Testing
## Screenshots
## Additional Notes
```

Description is where she explains the changes she made. Quickstart and Type of Change are checkbox lists, while Testing combines a written account with checkboxes. Screenshots are requested only "if applicable", to help explain the changes. Additional Notes takes any further context about the work.